**My requests run without errors on Claude Opus 5.6 now. What tuning is left before I call the migration done?**

Three tuning steps apply to Messages API code from any starting model. Test several effort levels, revisit your output token limit, and review your prompts. Effort deserves attention if you came from Claude Opus 5, Opus 4.8 or Opus 4.7, because the default effort on Claude Opus 5.6 is lower than on those models. Thinking is also always on compared with Claude Opus 4.8 and 4.7, and its tokens need a budget. For the prompt review, Anthropic's page "Prompting Claude Opus 5.6" covers what to change in your prompts.